**Q: If Claude just needs to read a long docs page or a news story through the beta browser toolset, `get_page_text` is the fitting action, correct?**

Correct. In the Claude API's beta browser toolset, `get_page_text` returns the page's visible text content as plain text and prioritizes article content. That makes it suited to articles, documentation and other text-heavy pages. Its input type, `BetaBrowserGetPageTextInput`, has a single field: an optional `tab_id`, a string or null that names the tab to act on. When `tab_id` is omitted, the action reads the active tab, so an empty object (`{}`) is enough as input. The call itself is a `tool_use` block with `name: "get_page_text"` and `toolset_name: "browser"`.